Two teams at a music streaming company share one task: configuring Claude in Slack. The backend team writes Java, the web team writes PHP, and a field name copied from one codebase to the other doesn't match.

The SDKs for the Claude Tag API (beta, Claude Enterprise organizations only) spell the settings according to language. The copied field is the one where Java and PHP disagree, by the case of a single letter:

| API setting | Java | PHP | C# and Go |
| --- | --- | --- | --- |
| `environment_id` | `environmentId` | `environmentID` | `EnvironmentID` |
| `guest_policy` | `guestPolicy` | `guestPolicy` | `GuestPolicy` |
| `reply_mode` | `replyMode` | `replyMode` | `ReplyMode` |

Should a third team join in C# or Go, it capitalizes the remaining names too: `Enabled`, `Instructions` and `Model`, plus `Settings` for the object that holds them.